**Why is there no `tool_response` in my failure hook?**

I copied my `PostToolUse` handler over to `PostToolUseFailure` in the TypeScript Agent SDK, assuming that the inputs were identical.

They differ. `PostToolUseHookInput` has `tool_response`, while `PostToolUseFailureHookInput` has no such field and gives you an `error` string:

```typescript
type PostToolUseFailureHookInput = BaseHookInput & {
  hook_event_name: "PostToolUseFailure";
  tool_name: string;
  tool_input: unknown;
  tool_use_id: string;
  error: string;
  is_interrupt?: boolean;
  duration_ms?: number;
  mcp_server?: McpServerProvenance;
};
```

Change the handler to read `error`. The failure input also adds an optional boolean, `is_interrupt`. Code that uses `tool_name`, `tool_input`, `tool_use_id` or the optional `duration_ms` carries over unchanged. So does `mcp_server`, which is present for tools from an MCP server on Agent SDK v0.3.274 or later.